An amateur observatory's control assistant has 32 tools, and its maintainer is about to delete a dozen after hearing that a request can carry only 20. Fourteen of them move the telescope or set exposures and need exact inputs. The rest look up star names and moon phases.

The number 20 comes from structured outputs on Claude Platform, and it concerns strict tool use: tools marked `strict: true`, whose inputs are constrained to their schema. On Claude 5.5 and earlier models, such as the assistant's Claude Opus 5, a request can have at most 20 strict tools, and non-strict tools don't count toward that limit. Marking only the 14 hardware tools as strict leaves six slots free, and the 18 lookup tools are not counted.

Those 14 strict schemas still share the request's other limits of 24 optional parameters and 16 union-type parameters.